`scripts/run_demo.py` starts the retail demo in Anthropic's anthropics/commerce-agents repository, in one of three forms. With no flag it runs the API on port 8000 and the storefront on port 3000. Adding `--merchant` runs the API on 8000 with the merchant portal on 3100, and `--all` runs both web apps over one API.

```bash
python scripts/run_demo.py retail               # API :8000 + storefront :3000
python scripts/run_demo.py retail --merchant     # API :8000 + portal :3100
python scripts/run_demo.py retail --all          # both web apps over one API
```